**Handoff checklist: what the operator and the authorization server's administrator exchange**

Two people must trade information before an OAuth authorization server can accept workload authorization grants, the signed JWTs that a self-hosted Claude Managed Agents deployment exchanges for access tokens. One is the deployment's operator. The other administers the authorization server.

*From the operator to the administrator*

- The deployment's issuer URL and the key set published at its `jwks_uri`. The administrator trusts both for grants. If the server fetches the key set, it keeps the copy for 5 minutes at most. If the key set is pasted in, each whole new set replaces the old one at once, including in any registered client.
- The `audiences` of the deployment's `auth.issuers` entry, needed only when this same server issues the deployment's single sign-on tokens. Those values stay out of agents' tokens. An MCP server that received such a token could otherwise call the deployment's API.

*Work in between, if the server requires a client*

Register one client that uses `private_key_jwt` under the deployment's key set. Pick an ID other than the deployment's issuer URL, allow only the JWT bearer grant type, and accept each `jti` once. Expect client assertions whose `aud` is the authorization server's issuer URL and whose `exp` falls 150 seconds after `iat`.

*From the administrator to the operator*

- The authorization server's exact issuer URL
- The token endpoint
- The scope names
- The client ID, if a client was registered
- A statement on whether any service on those ports, or on the MCP server's ports, trusts the deployment's network (an admin API is one example)